**Quick comparison please: when does thinking show up around tool calls for adaptive versus extended?**

On the Claude API, the two types differ at both points of a tool loop:

| Type | Ahead of the first call | Following a tool result |
| --- | --- | --- |
| Adaptive | If the request calls for it | If the result calls for it |
| Extended (deprecated) | Always | Only with a beta |

Adaptive thinking is conditional in both places, and its ability to think after a result is present on every model that has adaptive thinking. Extended thinking is unconditional at the start, but without the beta it doesn't reason once a tool result comes back. An agent that should be able to weigh tool output without a beta needs adaptive thinking, with code that tolerates responses lacking a `thinking` block.